`/mnt/session/outputs/` is the directory whose contents you can collect from a Claude Managed Agents session. Files that the agent writes there during the session can afterwards be listed and downloaded through the Files API, which the TypeScript SDK exposes in beta as `client.beta.files`. The `list` method finds the files and the `download` method fetches each one by ID.

```typescript
const files = await client.beta.files.list({
  scope_id: session.id,
  betas: ["managed-agents-2026-04-01"],
});
for (const f of files.data) {
  if (!f.downloadable) continue;
  const resp = await client.beta.files.download(f.id);
}
```